**Making a plugin's output style apply on its own**

A plugin author may want Claude Code to adopt the plugin's output style (its instructions for role, tone, and format) without the user selecting it. A plugin style can do this for as long as the plugin is enabled, and it takes priority over the user's own `outputStyle` value. If more than one enabled plugin does the same, load order decides, and the earliest wins. The option is off by default and applies to plugin styles only. It is the `force-for-plugin` frontmatter field:

```yaml
force-for-plugin: true
```